# Questions about effort and backup models for scripted Claude Code runs

**Does `/effort` in a `-p` run change my saved settings?**
No. `/effort` adjusts how much the model reasons, and in a `-p` run it affects that session alone. The same holds in the Agent SDK and in sessions attached to a remote worker, and certain interactive picks are session-only too. The command's output message tells you which outcome you got.

**Which `effortLevel` value fits the job?**
The setting accepts four strings. Pick `"low"` for short, scoped, latency-sensitive tasks that aren't intelligence-sensitive, since it reasons least. `"medium"` lowers token usage where cost matters and some intelligence can be traded away. `"high"` strikes a balance between tokens and intelligence, and `"xhigh"` buys deeper reasoning with more tokens.

**What if the primary model is overloaded or unavailable during the run?**
Set `fallbackModel`, which any settings file can hold and which is unset by default. It takes model aliases or IDs in the order to try them, and `"default"` expands to the default model. This project `.claude/settings.json` tries Sonnet 5 and then Haiku 5.5:

```json
{
  "effortLevel": "medium",
  "fallbackModel": ["claude-sonnet-5", "claude-haiku-5-5"]
}
```

**What does a fallback switch cost, and how long does it last?**
Claude Code stays on the next available backup until the turn ends, and the fallback model's prompt cache is cold for that turn. The following message returns to trying the primary model first.

**Can one run use different backups?**
Yes. The `--fallback-model` flag takes precedence over the key for one session.